Marcus, an IT manager at a wine importer, is writing a short FAQ for staff who have started using Claude in Word through the company's AWS account. The top question is whether Anthropic sees what they type.

For the Claude for Microsoft 365 add-ins on Amazon Bedrock or Google Cloud Vertex AI, the answer is the same whether the add-in connects directly or through a gateway. Anthropic collects information in accordance with that platform's terms, consistent with its arrangements with customers. It has no access to the customer's AWS or Google instance, including the prompts or outputs inside it. It does not train generative models with that content or use it for other purposes.

The FAQ should also state what Anthropic can see: metadata such as tool use and token counts, which it uses for analytics and product improvement. Microsoft Foundry deployments follow different terms, so Marcus's wording applies only to Bedrock and Vertex AI.